A developer writing a Vaadin 25 application in Java/Flow may want help with the theme, the visual design or the layout of forms. The same developer may also need UI tests that run without a browser, or a review that spots workarounds for things a Vaadin API already handles. The Claude marketplace plugin that addresses all of these tasks, with the aim of high-quality applications, is called Vaadin Skills.